**My teammate says careful prompt wording is the proper way to get schema-shaped JSON from Claude, and that anything else is overkill. Our ticket-triage service parses every reply against a fixed schema. Is she right?**

Not for this service. When Claude's reply has to be JSON that follows a schema, the Claude Platform feature to use is structured outputs, in place of prompting techniques for consistency.

Her approach has its place. Prompting techniques, such as spelling out the format or showing examples of the desired output, are the better fit when you need more flexibility than a schema allows. A triage service with one fixed schema doesn't sound like that exception, so use structured outputs, provided your model supports it.